**Establishing a lower bound first**

An accuracy score for a Claude classifier means more when there is a floor to compare it with. The Claude Cookbook guide "Classification with Claude" (May 19, 2024) gets that floor by guessing a category from `labels` for each insurance ticket. A real approach should beat the guesses by a significant margin, and the gap measures the value that context engineering contributes. Running the guesses through the Python scoring function `evaluate`, with test texts `X_test` and expected labels `y_test`, also confirms that the evaluation framework works. The guessing function is `random_classifier`.

```python
def random_classifier(text):
    return random.choice(labels)

evaluate(X_test, y_test, random_classifier)
```